Common Room's Prospector, which covers companies outside a user's workspace, carries no signals, scores or activity. The account-research skill of the Common Room plugin, in Anthropic's knowledge-work-plugins repository, draws two instructions for Claude from working with it. Claude must not infer any signals, scores or activity for a company found there. Every field taken from Prospector is also to be labeled as Prospector and kept separate from Common Room data.